**Writing a Go token provider for Claude with go-spiffe. Do I open the JWT source inside the callback or outside?**

Open it outside, once, and defer its `Close`. Only the fetch belongs inside the provider. Import `github.com/spiffe/go-spiffe/v2/workloadapi` and `github.com/spiffe/go-spiffe/v2/svid/jwtsvid`:

```go
source, err := workloadapi.NewJWTSource(ctx)
if err != nil {
	panic(err)
}
defer source.Close()

fetchJWTSVID := func(ctx context.Context) (string, error) {
	svid, err := source.FetchJWTSVID(ctx, jwtsvid.Params{Audience: "https://api.anthropic.com"})
	if err != nil {
		return "", err
	}
	return svid.Marshal(), nil
}
```

On failure the function returns an empty string with the error, and otherwise it returns `svid.Marshal()`, the JWT-SVID as a string. Pass it to the Anthropic Go SDK through `option.WithFederationTokenProvider`, and keep the audience identical to the `audience` on your Claude API federation rule.